Seeing `tls handshake failed` in the logs of an MCP tunnel proxy tells you that Anthropic rejected the proxy's certificate. The rejection happens during inner TLS, the TLS session that runs from Anthropic to your proxy in MCP tunnels on Claude Platform (research preview). Confirm that the server certificate has not expired. The Subject Alternative Name and the signing CA's registration are the other items to verify.